To clear a customer's eligibility for Enterprise Frontier Safeguards (EFS) while keeping their user profile, a platform on Claude Platform first confirms two conditions: the customer's traffic has already left EFS, and the customer won't be served with zero data retention (ZDR). With both met, it can work programmatically, sending the same API request that is described for removing the ZDR mark. It can also open the user profile in the Claude Console and switch off **EFS eligible**.